**Q: Anthropic publishes a system prompt for Claude Opus 5.5. Which product is that prompt actually for?**

It is the system prompt that Claude Opus 5.5 uses on claude.ai and in the Claude apps. Read it as a record of what the model runs with in those products, and note that it is published for this specific model version. You can find it at https://platform.claude.com/docs/en/release-notes/system-prompts/claude-opus-5-5.

If your real goal is writing better prompts for the model in your own application, a separate guide fits that need. "Prompting Claude Opus 5.5" covers behavioral differences and prompting patterns specific to Claude Opus 5.5: https://platform.claude.com/docs/en/build-with-claude/prompt-engineering/prompting-claude-opus-5-5.